A profitable job becomes a loss through a price that rests on an assumption nobody can see. That reasoning stands behind an instruction that Claude must not fill a missing job detail with an unstated guess while pricing a proposal; the detail is either asked about or assumed openly in writing. The instruction, worded "Never guess silently," appears in the discovery extraction reference of the proposal-builder skill in Anthropic's Small Business plugin.